Opting in to scripted orchestration looks different depending on where Claude Code is running. In the interactive CLI, there is a keyword trigger and also a mode called `/effort ultracode`. A Python program on `claude-agent-sdk` 0.2.90 or later needs neither one. Once `allowed_tools` includes `Workflow`, a plainly worded prompt such as "use a workflow to…" tells Claude to write an orchestration script in place of working turn by turn. The resulting run is a dynamic workflow.